Narrowing a connector usage report to "github" use in either Claude Code or Cowork takes three conditions: two on `product`, which are ORed, and one on `connector_name`, which is ANDed with them. Conditions are written `dimension:value`, up to 100 per request, on `connector_name`, `product`, `rbac_group_id` or `user_id`; an unsupported dimension gets a 400. They go in `filter[]` on the Claude API's beta Get Connector Usage endpoint, open to Claude Enterprise organizations with a `read:analytics` key:

```
GET /v1/organizations/analytics/connectors?date=2026-03-02&filter[]=product:claude_code&filter[]=product:cowork&filter[]=connector_name:github
```